**Timeline: what a Claude Tag workspace record shows as events happen**

The Anthropic Terraform provider's `anthropic_beta_claude_tag_slack_workspace` data source has five read-only attributes: `created_at`, `settings`, `slack`, `sources` and `updated_at`. Its optional arguments are `betas`, `find_one_by`, `id` and `include_inherited`. The illustrative sequence below follows the identifiers and the two timestamps for one Slack workspace.

**Before setup.** A lookup with `find_one_by.slack_workspace_id`, which takes Slack's identifier for one workspace, finds no match. Its `data` holds nothing when the workspace is not set up.

**At setup.** The workspace has an `id` beginning with `slws_`, which differs from Slack's identifier in `slack.workspace_id`. The same lookup now holds that workspace alone. The `created_at` value is the time of setup, whichever route was used, and it stays the same for as long as `id` does.

**A setting changes.** The `updated_at` value moves. It marks when Claude Tag's record of the workspace last changed, and every change to a setting moves it.

**A Bundle is attached or detached.** This does not by itself move `updated_at`.

**Something that no response holds changes.** The `updated_at` value can move here too, even though no setting differs.

Because of that last case, a later `updated_at` tells a reader to read the workspace again. It does not establish that a setting changed.